**I made a vault for one of my users. How does the agent actually get to use it?**

Creating a vault does not connect it to anything yet. In Claude Managed Agents (beta), a vault is the collection of third-party credentials for one end user, and you attach it per session by passing a list of vault IDs as `vault_ids` when the session is created. With the Python SDK:

```python
session = client.beta.sessions.create(
    agent=agent.id,
    environment_id=environment.id,
    vault_ids=[vault.id],
    title="Alice's Slack digest",
)
```

The parameter is a list even when it holds one vault. Its spelling varies across SDKs: Java uses `vaultIds`, PHP uses `vaultIDs`, C# uses `VaultIds`, and Go uses `VaultIDs`. Because the reference lives on the session, your product can be managed at the agent level and your users at the session level.